**I'm new to research reports, and the stacked area chart of product revenue blends everything into one continuous shape. How would a reader tell actual results from forecasts in the initiating-coverage skill's version?**

A divider line and a label mark the boundary. In the revenue-by-product chart from Task 4 of the initiating-coverage skill (equity-research plugin, Anthropic's anthropics/financial-services repository), `ax.axvline` draws a dashed gray vertical line between historical and projected years, at 2024 in the example. A gray "Projected →" label then sits just to the right of that line:

```python
ax.axvline(x=2024, color='gray', linestyle='--', linewidth=1, alpha=0.5)
ax.text(2024.2, ax.get_ylim()[1]*0.95, 'Projected →',
        fontsize=9, color='gray', ha='left')
```

The expression `ax.get_ylim()[1]*0.95` takes 95 percent of the y-axis upper limit, which places the text near the top of the plot.